Several activity types in the Compliance API's `GET /v1/compliance/activities` feed record security-control changes. `org_ip_restriction_created`, `org_ip_restriction_updated` and `org_ip_restriction_deleted` cover an organization's IP restrictions. `org_magic_link_second_factor_toggled` records the magic link second factor being toggled. `org_purview_sensitivity_label_updated` means a Microsoft Purview sensitivity label was added to or removed from the organization's list of blocked labels. `org_user_trusted_devices_revoked` means an organization admin revoked a member's trusted devices and signed the member out of all active sessions.